**Worked example: external study reports in Benchling's Data Entry Assistant**

Suppose a biotech team has several reports from external studies of a drug and wants to know how formulation relates to effectiveness. This illustration follows how Anthropic's case study describes Data Entry Assistant, one of the Claude-powered assistants in Benchling's R&D platform.

*Starting point.* The results sit in separate documents as unstructured data. Done manually, the next step is transcription, and Benchling co-founder Ashu Singhal regards that step as error-prone: "Almost always in these external study data transcription processes there's some data error that happens."

*Transformation.* Data Entry Assistant takes unstructured data from study reports or instrument files and turns it into structured, searchable records. The case study says this saves hours per study, and it reported that scientists save up to 2 weeks spent transforming complex data.

*Effect on errors.* According to the case study, automating the transcription with Claude significantly reduces these errors. The benefit reaches past the entry step, because a mistake made in transcription would otherwise cascade through the research process.

*The original question.* With the information automatically organized in standardized formats, the team can look across its reports together. The case study says this lets researchers investigate relationships that were previously hidden in disconnected documents, and its own example is the exact correlation between drug formulation and effectiveness across multiple studies. As Singhal put it, "So much of science is about answering questions off of data."